`allowed_callers` is an optional array on the web search, web fetch and advisor tool definitions in Claude Platform's beta Messages API (POST `/v1/messages`). Each entry must be one of four strings: `"direct"`, `"code_execution_20250825"`, `"code_execution_20260120"` or `"code_execution_20260521"`. The field takes an array even when it holds a single value.

```json
{
  "type": "web_search_20260318",
  "name": "web_search",
  "allowed_callers": ["direct"]
}
```